A JSON output schema, the structure sent in `output_config.format` on a Claude API request, is compiled by the API before Claude runs. Compilation sits ahead of generation, so a large schema can add latency to the request. A report format with many fields and nested objects is the kind of schema to time when response speed matters. Token counting, by contrast, works with structured outputs without compiling the schema.